The TRES Finance MCP server, at `https://ai.tres.finance/mcp`, comes bundled with the TRES Finance plugin for Claude Code. It provides GraphQL tools for querying and mutating TRES data. There are six of them:

- `build_query`
- `execute`
- `get_schema_summary`
- `get_viewer`
- `validate_query`
- `introspect`